To see that a primary owner accepted the Business Associate Agreement and switched on the HIPAA configuration by self-serve, look in the Compliance API activity feed for `org_hipaa_self_serve_enabled`. Extending that configuration to unified Claude, Claude Code cloud sessions and other cloud features is called the unified HIPAA configuration, and enabling it appears as `org_hipaa_full_configuration_enabled`. An owner's acceptance of the terms for using artifacts while the HIPAA configuration is on has its own type, `org_hipaa_artifacts_terms_accepted`. Each value can be passed in `activity_types[]` on `GET /v1/compliance/activities`.